The social-content-engine skill belongs to Anthropic's Small Business plugin, which lives in the anthropics/knowledge-work-plugins repository on GitHub. Its publishing instructions tell Claude to stage social posts and never to publish them. Staging here means setting a post up ahead of time, either as a scheduled item in HubSpot or as a row in a scheduling CSV. The rule holds whichever of those two paths runs. The stated reason is that the business owner controls go-live and can still cancel or edit the post.